**Why switching effort or model mid-conversation can slow the next call**

An application that swaps models, raises or lowers effort, alters thinking, or edits its tool list between Claude API requests can lose part or all of its cached prefix, even when every message stays the same. Whatever was lost has to be processed again before output starts. Each of those four changes counts as an invalidation of the prompt cache, so the model and its settings are best left constant across all requests that rely on prompt caching together.